Before deploying, Jun keeps a browser tab open on his team's status page and refreshes it. He would rather type a command in Claude Code and see the answer in the transcript.

A mod can do this through the mods API, which each hook receives as `$`. Since the hooks module has no network access of its own, the request goes through `$.http.fetch(url, init)`. It works over `http` or `https`, and once the body has been read it resolves to `{ status, ok, headers, text }`. Jun's JavaScript hook handles a `/health` command that his mod registered in its `session.start` hook:

```javascript
on('command.run', { command: 'health' }, async ($, e) => {
  const res = await $.http.fetch('https://status.example.com/health')
  return { text: res.ok ? res.text : 'Status ' + res.status }
})
```

Running `/health` prints the returned text in the transcript.